**Catalogue: the six bill exceptions in ap-processor**

An exception, in the ap-processor skill of Anthropic's small-business plugin (GitHub repository anthropics/knowledge-work-plugins), is a problem found while checking a vendor bill. The main check compares the bill's charges with the purchase order (PO), which shows what was ordered and the price, and with the receiving ticket or packing slip, which shows what arrived. A bill on which all three agree within tolerance is clean and needs only a glance. For problem cases the skill names six types.

1. **Price above PO.** The billed price exceeds the ordered price.
2. **Billed more than received.** The bill counts more units than the receiving ticket does.
3. **Received but never billed.** A receiving ticket has no matching bill. The skill's example says the bill is either coming or was missed, and calls this "Worth knowing before the month closes."
4. **Billed, never received.** The example reads: "Grainger inv 55019 for USD 612. No receiving record. Ask whether this shipped."
5. **Duplicate.** One invoice number turns up twice. In the example, Ferguson inv 88231 was emailed 3/2 as a PDF and appears again on the March statement, so one of the two is a copy.
6. **Unreadable field.** The example is a photo of a Watsco invoice whose vendor and date are clear but whose total is hidden by glare. Claude's line is "I need the total before this can be staged."

A single wording rule covers all six. Claude is told to give each exception the vendor, the invoice number, both numbers being compared and the dollar impact, because a vague exception gets ignored.